**Q: I'm new to the Zoom plugin for Claude and found a RUNBOOK.md in the iOS Meeting SDK folder. Does the skill need that file to work?**

No. The Meeting SDK iOS 5-Minute Preflight Runbook describes itself as a recommended operational convention, not a required skill file. The skill's entrypoint is `SKILL.md`. The runbook sits at `partner-built/zoom-plugin/skills/meeting-sdk/ios/RUNBOOK.md` in the GitHub repository anthropics/knowledge-work-plugins, inside the partner-built Zoom plugin, a Claude plugin for planning, building and debugging Zoom integrations. Its purpose is to give you a short set of checks to run before you begin deep debugging of a Zoom Meeting SDK integration on iOS.